**De-fluffing every round**

De-fluffing is a cleanup done in each round of eval hill-climbing on a Claude-powered app. It strips the prompt of advice that is vague and cannot be falsified. Without this pass, such text builds up like sediment as rounds go by, and it does two kinds of harm: it costs tokens, and it dilutes the instructions that actually matter.